**Q: What does "Could not move the new copy of this plugin version into" some path mean? I assumed the download had failed.**

It refers to the step after the download. When you install a plugin, Claude Code downloads a fresh copy of its files and then moves that copy into the folder for that version inside the plugin cache, under `~/.claude/plugins/cache`. The message `Could not move the new copy of this plugin version into <path>` says that this move failed.

The usual cause is another program using the folder while the install ran, such as a scanner still reading the freshly downloaded files or another process re-creating the folder. The file-system code appears in parentheses in the message, for example `(ENOTEMPTY)`, and `<path>` is the version folder, such as `/home/user/.claude/plugins/cache/acme-tools/formatter/1.2.0`.